**Q: Why is it so hard to organize nannies, cleaners, and home care workers?**

A: Ai-jen Poo, Co-founder and President of the National Domestic Workers Alliance (NDWA), points to invisibility. In a Q&A with Anthropic she said a person could walk into any neighborhood and not know which homes are also workplaces: "There's no list, no registry." Much of the work happens behind closed doors and in isolation, and in her words, "nobody knows you're working there except you and your boss." Poo said this invisibility defines the workforce and also defines the challenge of organizing and improving working conditions. She gave it as the reason technology has been such a powerful tool for NDWA.